**The promptable label and specialist assistants**

The promptable label, for Claude offerings with open-ended instructions and open-ended output, still applies to an assistant that covers just one field. Legal research is an example. If end customers (your own customers) can ask in their own words and get Claude's answers as written, the assistant is promptable. Non-promptable status requires a limit on the instructions, the output, or both that the product enforces, and a narrow subject area doesn't supply one in such an assistant.